MCP credentials and environment variables are the two categories of credential that a Claude Managed Agents (beta) vault can hold. The MCP category includes the types `mcp_oauth`, `static_bearer` and `wag`, while the second category has the single type `environment_variable`. An MCP credential uses `mcp_server_url` as its key. At session runtime, once the agent connects to a server at that URL, the token is injected automatically.